Three different bottlenecks confronted Base44 as it scaled up from a single engineer: new engineers had to be ramped, the experiment-and-validate cycle had to be compressed, and the lights had to stay on while the surface area kept growing. The description of the Code w/ Claude 2026 session "From one person to 80: Scaling a hypergrowth engineering org with Claude Code" says that what kept the team moving through all three was Claude Code.